**Briefing: app requests, subscriptions and entitlements in the Zoom Marketplace API**

This briefing covers the Zoom Marketplace API operations that link users to apps, as listed in the Marketplace reference of the Zoom plugin in Anthropic's knowledge-work-plugins repository. All of them carry the App tag.

**Requests seen from the app.** One path, `/marketplace/apps/{appId}/requests`, handles three operations. A GET returns the app's user requests (`getAppUserRequests`), a PATCH updates the app's request status (`updateAppRequestStatus`), and a POST adds app allow requests for users (`AddAppAllowRequestsForUsers`). The app's pre-approval setting has a path of its own and is updated with `POST /marketplace/apps/{appId}/preApprove` (`Updateapppreapprovalsetting`).

**Requests seen from the user.** To start from a person instead of an app, `GET /marketplace/users/{userId}/apps` gets that user's app requests (`getUserAppRequests`). The path ends in `apps`, although what it returns is requests.

**Subscriptions.** A user's app subscription is enabled or disabled with `PATCH /marketplace/users/{userId}/apps/{appId}/subscription`. This path needs both the user's identifier and the app's identifier, and its operation ID is `Enable/Disableuserappsubscription`.

**Entitlements.** Two read operations are available. `GET /marketplace/monetization/entitlements` gets app user entitlements (`getAppUserEntitlementRequests`) and has no placeholder in its path. `GET /marketplace/users/{userId}/entitlements` gets a user's entitlements (`getUserEntitlementRequests`) and names the user in the path.